In `ant` CLI output, `error.details.error_code` appears inside the response body of a refused request. The CLI prints that whole body when the Claude Platform Admin API refuses a request made while setting up customer-owned storage on Google Cloud Storage. Customer-owned storage is the Enterprise Frontier Safeguards feature, in beta, that keeps a workspace's Sealed Safety Data in a bucket in your own cloud account. Read the printed body to find the code.